**Q: My MCP server has long tool descriptions and detailed server instructions, and they seem to run into a length limit in Claude Code. Can I change that limit?**

Yes. Claude Code 2.1.280, released on September 22, 2026, added the environment variable `CLAUDE_CODE_MAX_MCP_DESCRIPTION_LENGTH` for this purpose. It changes the cap of 2,048 characters that Claude Code places on both MCP tool descriptions and MCP server instructions. Keep its scope in mind before you set it: the variable applies to every MCP server in the session, so a value you choose with one server in mind also governs all the other servers connected to that session.